**Moving my Claude eval improvement loop from my laptop to a throwaway remote box. Anything about the per-round routine need to change?**

Add one step: after each round, copy that round's `vN/` directory to storage that survives the session or machine. This applies to any ephemeral environment for an eval hill-climb, such as a CI runner or a remote session.

The `vN/` directory is the round's record. It contains the per-case results in `results.jsonl`, the aggregate in `summary.json`, the transcripts in `traces/`, and the `change.*` files describing what was changed. Every number you report has to be backed by that layout, and cumulative spend is computed from it. The copy is in addition to writing `vN/` as usual, and it is done for each round.